Most of a museum audio-guide backend is ordinary blocking Java, but one endpoint, which drafts exhibit descriptions, should hand a request to Claude and carry on working. The team is also about to start a new kiosk service in which nothing should wait.

The Anthropic Java SDK has a route for each case. Its default `AnthropicClient` is synchronous, so the existing backend keeps that client and inserts `async()` before the service method. The kiosk service can begin with an `AnthropicClientAsync`. Both routes return a `java.util.concurrent.CompletableFuture<Message>`.

```java
MessageCreateParams params = MessageCreateParams.builder()
    .maxTokens(1024L)
    .addUserMessage("Describe a bronze-age axe head for museum visitors")
    .model(Model.CLAUDE_OPUS_5_6)
    .build();

// Existing backend
AnthropicClient client = AnthropicOkHttpClient.fromEnv();
CompletableFuture<Message> draft = client.async().messages().create(params);

// New kiosk service
AnthropicClientAsync kioskClient = AnthropicOkHttpClientAsync.fromEnv();
CompletableFuture<Message> kioskDraft = kioskClient.messages().create(params);
```

The two clients here belong to two separate applications, and each application should create only one client.